**Q: One of our senior engineers is leaving soon and takes a lot of know-how with her. Is there anything in Claude's toolkit for keeping it around?**

Skills are what Anthropic recommends for this. A skill is a set of instructions, optionally with scripts, templates and assets, that teaches Claude how to do something. Anthropic's December 19, 2025 article on skills and Model Context Protocol (MCP) servers lists "workflows that should survive when team members leave" among the best uses, and describes the result as institutional knowledge encoded in reusable instructions. The article also recommends skills for domain expertise that a team wants to capture and share, naming research methodologies, code review standards and writing guidelines. Your engineer's code review standards would fit that category directly.